How Inference hooks treat uploaded files can be read from `inference_hooks_config_updated` activities in the Claude Compliance API feed, `GET /v1/compliance/activities`. Whether uploads are validated appears in `validate_file_uploads`, and whether the organization's endpoint receives content besides metadata appears in `send_file_content`. The size limit, in bytes, is `file_upload_max_bytes`; an upload's wait for the verdict, in milliseconds, is `file_upload_verdict_timeout_ms`. Expect null or absent values when a save omitted a setting that is unavailable to the organization. The record from turning Inference hooks on (it sets `enabled` to false) also leaves them null or absent unless file validation was on.